A product manager at a logistics firm checks chatbot answers by comparing them word for word with approved text. Good answers keep failing because they are phrased differently or add a helpful sentence.

Grading by a judge model suits this problem, as shown in the end-to-end evaluation of the Claude Cookbook guide "Retrieval augmented generation" (July 2, 2024). There a judge model compares each generated answer with a reference answer. In the recorded run, the judge, Claude 3.5 Sonnet, marked an answer correct when it captured the substance of the reference. Rewording did not count against an answer, and neither did extra detail, on two conditions: nothing contradicted the reference, and no critical information was missing. One answer comparing Claude 3 Haiku with Claude Instant 1.2 added context windows and pricing beyond the reference and was still marked `true`.